**Finance wants a link backing up the discounts in my Claude cost model. I used 50% for batches and some caching rates a coworker gave me. What do I send them?**

Send them the Claude Platform Pricing page: https://platform.claude.com/docs/en/about-claude/pricing. It carries the full price list, and both batch discounts and prompt caching rates are on it.

Your 50% figure matches the Batch API discount. Check the caching numbers model by model, because the price of a cache read is not the same everywhere. On Claude Opus 5, a legacy model, a cache read costs $0.50 per million tokens, which is 10% of its $5 base input price. On Claude Opus 5.6 a read costs 5% of base input, and on Claude Fable 5.2 it costs 2.5%.